**Our program director assumes she can get an exception to any rule in the AI policy if she asks nicely. Are there things nobody can do with Claude?**

Yes. In the example nonprofit AI use policy from Claude Academy's tutorial, the "not permitted" list binds everyone and has no exception process. It has four items:

1. Entering client health or disability records, unless the organization has the HIPAA-ready version of Claude (Enterprise plans only).
2. Treating Claude's output as the final decision on a client's eligibility, benefits or services.
3. Anything that impersonates a real person.
4. Doing work the policy covers on a personal Claude account or in any other AI tool.

Requests to the policy owner belong to the separate ask-first tier. The tutorial advises keeping the hard lines few, because a long list reads as a warning.